To get a mockup, a screen flow, a landing page, or a poster from inside Claude Code, describe it in a brief and pass that brief to the `/design` skill, as in `/design a settings screen for a mobile banking app`. The drafts arrive as artboards sharing a single canvas, published as a Claude Design artifact. Your account needs the Design template available, your session needs artifacts available, and the version must be at least v2.1.265. A different set of requirements covers Claude Desktop when it runs on a third-party provider.